To find out what happened on a call handled by a Vapi voice agent, Claude can list the calls and read transcripts, summaries and outcomes. Placing calls is possible too: Claude can start an outbound call from one of the user's agents. The tools `list_calls`, `get_call` and `create_call` are among those for calls, and they come with the Vapi MCP connector in the Claude marketplace.